**Turning Claude off in one Slack channel without touching the rest of its config**

*Q: I want Claude quiet in a single channel. Do I need to fetch all of its Claude Tag settings and send the whole object back so nothing gets wiped?*

A: There's no need to. An update in the Claude Tag API (beta, Claude Enterprise organizations only) takes the channel's API ID, which starts with `slch_`, plus only the settings to change. In Python, with an Enterprise Admin API key in `ANTHROPIC_API_KEY`:

```python
import anthropic

client = anthropic.Anthropic()

channel = client.beta.organization.claude_tag.slack_channels.update(
    "slch_011CZkZmRt4vNq8sHbYw2KdX",
    settings={"enabled": False},
)

print(channel.settings.enabled)
```

Setting `enabled` to `false` turns Claude off, and the channel's other settings stay as they were. The C# and Go SDKs name this field `Enabled`.